**Quick curl for listing RBAC roles?**

I want to test from a terminal. Also, do I have to send a version header?

**Answer:** With your key in the `ANTHROPIC_API_KEY` environment variable, this calls the Claude API's List RBAC Roles endpoint:

```bash
curl https://api.anthropic.com/v1/organizations/rbac_roles \
    -H 'anthropic-version: 2026-10-21' \
    -H "Authorization: Bearer $ANTHROPIC_API_KEY"
```

The key is sent as a bearer token in the `Authorization` header. As for the version header, `anthropic-version` is optional for this endpoint, and the command above sets it to `2026-10-21`. List RBAC Roles is part of the beta organization API, and the RBAC Roles API is available to Claude Enterprise organizations only.